**What do `$schema`, `description`, `version` and `metadata` do at the top of a Claude Code marketplace file?**

I inherited a `marketplace.json` and want to know what I'm looking at before I touch it.

**Answer:** All of them are optional. `$schema` is a JSON Schema URL that gives your editor autocomplete, and Claude Code ignores it at load time. `description` is the marketplace description shown to users, and `claude plugin validate` warns when it's missing. `version` is the version of the marketplace manifest.

Under `metadata`, the keys `metadata.description` and `metadata.version` are an alternate location for `description` and `version`. `metadata.pluginRoot` does a different job: it names the directory that bare plugin source names resolve under, so check the entries' `source` values before changing it.